Working with standup reports from Claude maps to four tools named `post_report`, `list_reports`, `edit_report` and `delete_report`. The standups themselves are handled by three more, which are `create_standup`, `list_standups` and `get_standup_participation`. These seven tools belong to the Claude marketplace integration for Geekbot, which runs async standups in Slack and Microsoft Teams and needs a paid plan for use with Claude.